A job-search assistant on `claude-opus-5-6` is supposed to query four listing sites at once, yet as conversations go on it asks for one site per reply. Its developer is about to spend the afternoon rewording prompts.

The message history deserves the first look. When Claude makes fewer parallel tool calls than expected (parallel meaning several `tool_use` blocks in one response), wrongly formatted tool results are the most common cause. This app appends a new user message whenever a site answers, and a history like that "teaches" Claude to avoid parallel calls.

To fix it on the Claude Messages API, the code gathers the `tool_result` blocks for all calls in an assistant turn and sends them in one user message, ahead of any text. With async tools, an optional feature for slow custom tools, the rule covers only each call's first result block.